# Troubleshooting: A C# Managed Agents Client Hangs or Fails Mid-Turn

These entries cover the session event stream of Claude Managed Agents (beta) in the C# SDK.

**Symptom: `TaskCanceledException` while enumerating the stream.** The stream stalled. A stream can also simply end, or throw, before the agent's turn is finished. The remedy is a fresh stream on the existing session. Resending the user message is the wrong fix, so keep that call out of your recovery code.

**Symptom: after a reconnect, the loop waits forever.** The turn probably finished while you were disconnected, so no closing event is coming. Check for two conditions before you read the new stream, and exit if either holds:

- The session is `terminated`.
- The most recent status event is an idle whose stop reason is not `requires_action`, and the history has no `user.message` or `user.define_outcome` event after it.

An idle with `requires_action` is different: the session is waiting on your client, so carry on and answer it.

**Symptom: a call that still needs an answer is treated as finished.** When you work out pending calls from the history, look at `ProcessedAt` on each event. Leave out any event that lacks this value, and do not add its ID to your handled set. A queued tool confirmation, for example, can still be dropped.

**Symptom: no events are read while a tool runs or a person decides.** A loop of the form `await foreach (var e in stream.Enumerate())` that awaits each tool and approval inline deals with a single call at a time. Give slow custom tools (the ones your own code executes) and slow approvals their own tasks, so that the loop goes back to reading.